**`mcp_toolset` with an explicit pin**

`mcp_toolset` is the entry in a Messages API request's `tools` array that configures one Model Context Protocol (MCP) server for the MCP connector (beta). Giving it a `tools` field of its own pins the server's list. Copy the entries from that server's `mcp_tool_listing` response block, and send `mcp-client-2026-09-15` or `mcp-client-2026-11-21`. Each `name` is spelled as the server lists it, with no server name added.

```json
{
  "type": "mcp_toolset",
  "mcp_server_name": "example-mcp",
  "tools": [
    {
      "name": "echo",
      "description": "Returns the text it receives.",
      "input_schema": {
        "type": "object",
        "properties": { "text": { "type": "string" } },
        "required": ["text"]
      }
    }
  ]
}
```